**`latest_version_id` differing from `served_version_id`**

A mismatch between `latest_version_id` and `served_version_id` on a Claude Enterprise plugin means the newest version is not the one members are served. The plugin's `reach` and `content_scan` in the Plugins API say nothing about that newer version, because they describe the served one only. To check it, list the versions:

```http
GET /v1/organizations/plugins/{plugin_id}/versions
```

Bear in mind as well that `reach` is a stored value, and for an older version it can understate how far the version reaches.